**When a Bash sandboxing change in Claude Code doesn't get saved**

A change to Bash sandboxing settings in Claude Code doesn't always get saved. Bash sandboxing restricts the write locations and the reachable websites or servers of Claude's shell commands. A sandbox key may already be set in managed settings or with the `--settings` flag, the Linux distribution may be on WSL1, or the write to the settings file may fail. These situations match three errors from the `/sandbox` command, in the same order:

- `Sandbox settings can't be changed here`
- `Sandboxing needs WSL2`
- `Sandbox settings not changed`